**Why did V2 sessions in the TypeScript Agent SDK need two calls per turn? Seems like send() should just return the reply.**

The split was deliberate. In the V2 session API, `send()` had one job, dispatching your message, and `stream()` had another, streaming the response back. Because these were distinct steps, your code had a clear place to act between turns. You could, for example, finish reading a response, process it, and only then send the follow-up.

In V1's `query()`, by contrast, input and output both flow through a single async generator, and multi-turn logic means restructuring around an input generator.

The two-call design now matters only for code on Agent SDK 0.2.x or earlier, since TypeScript Agent SDK 0.3.142 removed V2 and it is no longer supported.